**Admin API keys: ownership and lifetime in Claude Enterprise**

Admin API keys belong to the organization, not to the individual who created them, and a key created in claude.ai does not expire. Removing the creator from a Claude Enterprise organization ends that person's own access but leaves their keys working. The same is true of deprovisioning them through the identity provider. Downgrading the creator's role changes nothing about the keys either: each one stays active with its original scopes, the permissions that determine which endpoints it can call.